**Fixing a mismatched CA upload without breaking an MCP tunnel**

Requests on a Claude Enterprise MCP tunnel fail if a certificate authority (CA) that is in use gets revoked. For that reason, the fix for a wrong CA upload is narrow: the Owner revokes the single row that was just added, then adds `ca.crt` once more. You find out whether this is needed by setting the new row's full fingerprint beside the SHA-256 value you printed from your local `ca.crt`, which is the fingerprint comparison step.